A failed request is the first sign of an overlong input for an app that sends uploads straight to the Claude API with no size check. Cost goes unchecked as well: any PDF that fits the model gets sent, no matter how expensive the summary turns out to be. Both behaviors come from not knowing the input size in advance. Token counting supplies that size, since `client.messages.count_tokens()` returns the request's input tokens before the app commits to sending.